Encrypting the data stored for a Claude API Workspace with an organization's own key takes a customer-managed encryption key (CMEK) configuration. The organization must have CMEK enabled, and it creates key configurations through the External Keys API. The ID of the configuration then goes into the Workspace's `external_key_id` field, which is write-once. That field, typed as a string or null, is both an optional body parameter of the beta Create Workspace endpoint and part of the `BetaWorkspace` object it returns.